**Pairing session: mounting the signing key under Docker Compose**

Ines and Tomas are enabling agent identity (signed tokens that name each agent to MCP servers) on a self-hosted Claude Managed Agents stack that runs on a Linux host.

**Tomas:** The issuer URL is chosen, the key exists, and the public keys are online. That's three of the six steps. I could regenerate the key to be sure it's clean.

**Ines:** Leave it. Repeating creation and publishing can overwrite the key and put out another, and then receivers refuse our tokens. What remains is giving the server the key, changing the settings file, and restarting.

**Tomas:** Our archive has a `compose` directory.

**Ines:** Then the key's directory goes inside it, and we fix ownership from the directory that holds it:

```bash
mv agent-identity compose/agent-identity
cd compose
sudo chown -R root:root agent-identity
```

**Tomas:** Would I need that `chown` on my laptop?

**Ines:** Not with Docker Desktop on macOS, and not with rootless Docker. This host uses neither. Now open `docker-compose.yml` and find the `cma-server` service. Remove the line `volumes: *server_mounts`, and uncomment the `volumes:` block under it.

**Tomas:** Done. Didn't we edit `x-server-mounts` last month?

**Ines:** We did, so repeat that edit in the block you just uncommented. With the line gone, `cma-server` doesn't read that list anymore.

They add the `agent_identity` section and the receiver's hostname to the settings file.

**Tomas:** Shall I restart the stack?

**Ines:** For this setup, don't restart. From the Compose file's directory, run this instead:

```bash
docker compose up -d
```